Already part of a Claude Console organization that has access to self-hosted Claude Managed Agents? Then sign in at https://platform.claude.com and switch to that organization. If your organization does not have access yet, you need to request the download before you can host the service and its sandboxes on your own infrastructure. The people to contact for that request are your Anthropic account team.